**Hey! I'm updating an internal wiki page on Claude's 1M context limits that dates from early March 2026. Which numbers and rules went stale?**

Two limits changed on March 13, 2026. First, Anthropic removed the dedicated 1M rate limits for all supported models. Your standard account limits applied across every context length from then on, so any wiki row for a separate long-context rate limit can go.

Second, the media limit rose from 100 to 600 images or PDF pages for each request. Keep the condition next to that number: the 600 figure was announced for requests using the 1M token context window. On the same day, that window left beta for Claude Opus 4.6 and Claude Sonnet 4.6.